Atomic Red Team is an open-source library of small, safe tests, mapped to techniques in MITRE ATT&CK, the standard vocabulary of attacker techniques. Anthropic's Zero Trust for AI agents guide suggests running a handful of these tests and then checking which ones the team's existing logging actually detected. The guide describes this as a one-afternoon exercise that produces a concrete coverage map.